How an existing organization joins a company's parent organization depends on its type. For a Claude Enterprise organization, the route is the account team. For a Team plan or a Claude Platform organization on one of the company's verified domains, a parent owner or admin can send the invite without that step. The self-serve invite is on the Organizations page in Claude centralized management, the beta admin console for Enterprise plans.